Sending a customer a filtered view of ledger transactions in TRES Finance takes a URL that already carries the filters, whether they concern dates, wallets, assets, tags, status or amounts. Requests worded as a "filter URL", "dashboard link" or "ledger link" call for such an address, which lands on the ledger's Transactions tab and can be kept for later use. In Claude Code, this job belongs to tres-ledger-link, one of the skills in the TRES Finance plugin found in the GitHub repository anthropics/claude-plugins-community.